After writing the conditions that decide which external logins qualify, Marcus, a site reliability engineer at an online retailer, still has to say whose identity the resulting Anthropic tokens will act as.

That is the job of the `target` block in the `anthropic_federation_rule` resource of the Anthropic Terraform provider, a public beta. The rule mints OAuth access tokens, and `target` names the identity those tokens act as, which is currently always a service account. The block has one required nested attribute, `service_account`. Inside it, the optional String `service_account_id` is the tagged ID of the service account to mint tokens for:

```terraform
target = {
  service_account = { service_account_id = "svac_01SDCCSbTxrXDpWc1phhtcfK" }
}
```

Marcus replaces the example ID with his own service account's ID. For rules enabled via `workspace_ids` or `applies_to_all_workspaces`, that account must be a member of the workspace the token is scoped to.